**I'm new to Claude Academy and keep seeing "inner loop" and "outer loop" in the creative work course. Which topics go with which loop?**

In the Claude Academy course "AI Fluency for creative work", each loop is a section of the outline, and each one pairs two topics. The Inner Loop covers Description and Discernment. The Outer Loop covers Delegation and Diligence. Each section's lesson is titled with its pair: "Description and Discernment" for the first and "Delegation and Diligence" for the second. The Inner Loop comes first, right after the lesson "The 4D Framework", and The Outer Loop follows it. If you want to review Discernment, open The Inner Loop; for Diligence, open The Outer Loop.